The `daily-production-report` skill, part of Anthropic's Claude for Manufacturing plugin, ranks a plant's downtime log by minutes and by frequency in the morning report. When the reason codes on those stops are inconsistent, or a heavy share of them read "Other", the skill tells Claude to report the coverage problem. It treats poor reason-code coverage as a finding of its own rather than as a data-cleaning task.